Claude Managed Agents Memory entered the Anthropic Ruby SDK as a public beta in version 1.36.0, released on 2026-04-23. The `agent-memory-2026-07-22` beta header was added later, in version 1.55.0 on 2026-07-02. The date inside the header name, 2026-07-22, differs from the date of the SDK release that added it.